**Q: How carefully should I check what Claude Cowork hands back, and what should I be looking for?**

Read a Claude Cowork deliverable the way you'd read a draft from someone you trust but don't yet fully know, with your discernment turned on. Three checks matter, especially the first few times:

1. **Does it meet the actual objective?** Look for a result that is subtly different from what you asked for.
2. **Are the facts accurate?** Confirm any facts or figures by reviewing the source material. Start by asking Claude which documents it pulled from, then check them yourself.
3. **Does anything sound made up?** Treat a specific date, name or quote that you can't trace to an input as a flag.